`LanguageModelSession`, `Tool`, `@Generable` and `Transcript` belong to Apple, even in an app that uses the beta Swift package Claude for Foundation Models. They are part of the Foundation Models framework surface, which Apple documents at https://developer.apple.com/documentation/foundationmodels. In this line, the session type and the `tools:` array come from the framework, and `FindRestaurantsTool` is an app type conforming to `Tool`:

```swift
let session = LanguageModelSession(model: model, tools: [FindRestaurantsTool()])
```

The Messages API that the package calls underneath is covered by the Claude API reference.